JSONL is the file format required for an Amazon Bedrock finetuning dataset, according to the August 2024 Claude Cookbook tutorial on finetuning Claude 3 Haiku. A JSONL file holds one JSON object on each line. Every line is a training example with a `system` string and a `messages` list of user and assistant turns, shaped like this:

```
{"system": "<optional_system_message>", "messages": [{"role": "user", "content": "user message"}, {"role": "assistant", "content": "assistant response"}, ...]}
```

Each entry in `messages` carries a `role` and a `content` value, and the `system` message can be omitted.